**Checking both the environment and the command line for a stronger credential**

A wrapper script calls `ant` 1.43.0 with valid settings for Claude Models on Google Cloud (Anthropic managed), but the status check doesn't report `Google Cloud` as active. A higher-ranking setting may remain in two places. On the command line, look for `--auth-token-stdin`, `--api-key-stdin` and `--profile`. In the environment, look for `ANTHROPIC_PROFILE`, `ANTHROPIC_AUTH_TOKEN`, `ANTHROPIC_API_KEY` and Anthropic's Workload Identity Federation variables. Each one wins over the Google Cloud settings, so remove all of them and rerun `ant auth status`.